Frustrated by a key that won't attach, the developer of a museum audio-guide writer considers deleting every condition from the AWS key policy to see what happens. On Claude Platform on AWS, where the key serves as a customer-managed encryption key (CMEK), two similar-looking conditions need opposite treatment.

`aws:SourceArn` stays, and removing it is never the fix. When the policy doesn't list workspaces, the developer should confirm that this condition matches the ARN (Amazon Resource Name) of the workspace being attached.

`aws:SourceAccount` goes. Anthropic's calls to the key send only the source ARN, so a policy with a source-account condition makes the attach fail. It has to be removed from both service principal statements, not just from one of them. With `aws:SourceAccount` gone and `aws:SourceArn` kept and correct, the developer clicks **Save** again.